**Basic search, but no fetch and no Managed Agents**

One platform lets Claude search the web with `web_search_20250305` and use tool search, yet gives it no web fetch, code execution or advisor tool, and no `_20260209` dynamic filtering. It has no Managed Agents or self-hosted sandboxes either. Developers also go without Message Batches, the Files API, the Models API, message threads, the MCP connector, programmatic tool calling, Agent Skills in the Messages API, `inference_geo` and OpenTelemetry API spans. That platform is Google Cloud Vertex AI, also called "Claude Models on Google Cloud (Google managed)".